**Q: Any demos in the Solve Intelligence and Blitzy webinar, or just talk?**

There are demos. Anthropic's webinar "Building Products on Claude Opus 4.7 — A Customer Success Story with Solve Intelligence and Blitzy" includes two live product demos. In them, Solve Intelligence and Blitzy show how they have integrated Claude into their products, using what Anthropic's listing calls "real workflows and real results." The demos are one of three things the webinar says viewers will learn from. The other two are a look at prompting in production and the lessons both teams learned. The webinar is offered on demand.